**`RegisterRunner failed: getaddrinfo EAI_AGAIN api.anthropic.com`**

This error, from a Claude Code self-hosted runner that exits under the runner egress rule, means the runner is registering directly instead of through the self-hosted Agent Proxy. Troubleshoot in this order:

1. Check that the runner gets the proxy's address.
2. Look for an older `claude`, including one that a wrapper script starts.
3. Update every copy of the proxy, then the runner's Claude Code.
4. Check for settings that make it register directly.

Leave DNS closed and `HTTPS_PROXY` unset.